**Q: Still on Claude Opus 5. Was per-message effort only for the 5.1 models? If not, where does the setting go?**

Claude Opus 5 was included. Per-message effort entered beta for Claude Opus 5, Claude Fable 5.1, and Claude Mythos 5.1 on the Claude API on September 1, 2026, and on Google Cloud on September 3, 2026.

The setting goes inside the conversation. Add a message with `role: "system"` to the `messages` array and give it `output_config.effort`. The new effort applies to later turns, and the prompt cache is preserved. Your requests need the `mid-conversation-output-config-2026-07-01` beta header, which is the same on both platforms.